**Old design notes at my new job mention `claude-mythos-preview`. What replaced it, and does each successor come with its own quota?**

`claude-mythos-preview` was the invitation-only start of Anthropic's Mythos line. Claude Mythos 5 succeeded it, Claude Mythos 5.1 succeeded Claude Mythos 5, and Claude Mythos 5.2 (`claude-mythos-5-2`) came next. All three numbered models are for verified organizations only.

They do not get separate quotas. Claude Mythos 5, Claude Mythos 5.1 and Claude Mythos 5.2 count against one combined rate limit, so a request to any of them uses the same allowance. If your team runs two Mythos versions side by side during a migration, size the total traffic against that single limit.